# Cloud or Computer: What Claude Cowork Needs from Your Device

Claude Cowork, the agentic task feature on paid Claude plans (Pro, Max, Ultra, Team and Enterprise), runs its sessions remotely in the cloud, yet some capabilities reach into your own machine. Knowing which is which tells you when you can shut the laptop.

**Tied to your Claude account**

- *Sessions and their files.* They are stored with your account and follow you across desktop, web and mobile, so a task begun at your desk can be steered from your phone.
- *Work in progress.* In cloud sessions, closing the laptop or stepping away doesn't stop Claude. It splits complex work into smaller tasks, coordinates them as parallel workstreams through sub-agents, and keeps long-running tasks going without conversation timeouts or context limits cutting in.
- *Scheduled tasks.* These saved tasks run on demand or automatically on the cadence you choose. They execute in the cloud with no device online.

**Tied to the desktop**

- *Local files.* On desktop, Claude reads and writes the files on your computer directly, which removes manual uploading and downloading.
- *Browser actions.* Claude can open sites, read pages, click, type and complete forms. The desktop default is a browser built into the Claude Desktop app, with nothing to install. People who already use Claude in Chrome have Claude working in their own browser instead, and the preference can be changed anytime in **Settings > Cowork**.

Local file access and browser use require the Claude Desktop app for macOS or Windows to be open and connected, even though the session itself runs in the cloud.